A badge reading **Custom tier** tells an administrator nothing about the real usage tier when the organization uses Claude Models on Google Cloud (Anthropic managed), because all such organizations get the same badge. It appears at `platform.claude.com/spending/rate-limits`, the Claude Console page that lists the organization's rate limits. A script or service that needs those limits programmatically can read them through the Rate Limits API.